**The Inference hooks `tool_result` block**

`tool_result` blocks deliver tool output to the AI security server that returns verdicts for Inference hooks, a feature for Claude Enterprise organizations only. The block has four fields besides `type`:

- `content`: the output as text, with parts joined by newlines. Binary parts such as images are replaced by placeholder markers, and raw bytes are never sent.
- `is_error`: whether the tool call failed.
- `tool_use_id`: the `id` of the matching `tool_use` block.
- `tool_name`: the tool's name, included so a policy can condition on tool identity without cross-referencing an earlier block.